`errors` and `notes` are arrays of strings in Claude Code's `claude plugin list --json` output. `errors` holds load errors, and `notes` holds warnings that aren't load errors, such as authoring issues or packages that aren't installed. Their companions `errorDetails` and `noteDetails` contain one object per entry, giving a diagnostic `type` and the names it refers to, such as the plugin, marketplace, server, or file. From v2.1.349, some `errorDetails` objects have a `cause` field naming what went wrong, for example `not-enabled` or `not-cached`.

```bash
claude plugin list --json
```